**The test sandbox in the Claude Security GitHub Action**

The Claude Security GitHub Action includes agents that check a fix, and these may run the repository's tests in the sandbox. Downloads and services fail there, and the home folder is hidden. What the tests need is therefore installed in an earlier step, which carries the condition given under "External branches" in the plugin's CI.md and changes no tracked file. With the sample workflow's two jobs, only the second runs tests, and the install step uses this condition:

```yaml
if: (github.event.pull_request.head.repo.full_name == github.repository || !github.event.pull_request) && github.job != 'claude-security'
```